**I found `too_many_requests` in my tool results, so I raised `max_retries` on the Python client. Nothing changed. Why?**

Client retries can't reach this problem. When a server tool in the Messages API is throttled, the API call itself still returns HTTP 200, with `too_many_requests` reported as a tool-result error inside the response. The Anthropic Python SDK retries connection errors and 408, 409, 429 and ≥500 responses, so a 200 never triggers a retry, whatever value `max_retries` holds.

Two things do help. On your side, lower concurrency by running fewer questions at the same time. Alternatively, contact Anthropic support and ask for higher tool rate limits, which are separate from your model token limits.